Claude for Manufacturing's `custom-connector` skill connects the plugin to plant systems through an access ladder of seven rungs, running from a vendor MCP at the top to a scheduled export contract at the bottom. At every rung, the skill instructs Claude to state three things plainly: what the customer gets, what it costs, and how it will eventually break. Its quick start closes on the same point: "Say how it will break, while the customer is still listening".